The Agent Battle event server, from the Minecraft workshop demo in anthropics/cwc-workshops, reads several environment variables besides its keys. `MC_SEED`, the event's shared world seed, is required. `PUBLIC_URL` is recommended and gives the server's own public base URL for the join panel and share block. The others are optional: `EVENT_NAME` is the display name on the cast view (the projector page), `PORT` defaults to 8888, `DATA_DIR` says where the board snapshot lives (default `./data`, the place to mount a volume), and `REPO_URL` / `REPO_DIR` are shown on the join panel and QR code.